**How to set up and run the weekly sweep in policy-monitor**

These steps apply to the policy-monitor skill in the `privacy-legal` plugin of the anthropics/claude-for-legal repository. Sweep mode compares saved work product with the privacy policy.

1. **Check the configuration.** The skill loads three sections of `~/.claude/plugins/config/claude-for-legal/privacy-legal/CLAUDE.md`. `## Regulatory footprint`, under `## Who we are`, lists the regimes in scope, such as GDPR, CCPA/CPRA and other state consumer privacy laws, GLBA, HIPAA, FERPA, COPPA, VPPA and CPNI. `## Privacy policy commitments` summarizes the published policy, while the actual policy document remains authoritative for suggesting edits. `## Outputs` holds the outputs folder path, the policy document location and the last sweep date.

2. **Clear any placeholder.** While `## Outputs` still contains `[PLACEHOLDER]`, Claude is told to report that outputs aren't configured and to offer a direct-query check instead. Running `/privacy-legal:cold-start-interview` and supplying the outputs folder path enables the crawl.

3. **Run the command** with no argument, or with `--sweep`. Passing a description of a proposed practice would start direct query mode instead.

```
/privacy-legal:policy-monitor
```

4. **Review the results.** The skill has Claude scan the outputs folder for files added since the last sweep, extract the approved practices from each one and diff them against current policy commitments. Each gap comes with a quote from the current policy, a description and drafted suggested language. Claude then updates the Last policy sweep date in the config file.

5. **Arrange the weekly cadence yourself.** Scheduled execution needs a scheduled-tasks integration, and the plugin does not bundle one. Set a recurring reminder in a calendar, task manager or CI to run the command each week.